A request form from the admin at a ski-resort operator asks which permissions the new Claude credential should carry. The developer filling it in is building a seasonal staffing view that shows each Claude Enterprise organization, its teams, and the people on them.

The Compliance API divides its directory and settings endpoints between two scopes on the Compliance Access Key:

| Scope | Covers |
| --- | --- |
| `read:compliance_user_data` | User, user-preference, and group-member endpoints |
| `read:compliance_org_data` | The remaining directory and settings endpoints, such as List organizations |

The staffing view touches both rows: organizations and groups fall under the second, while users and group members fall under the first. The form should therefore request both scopes when the key is created, which is the rule for any key meant for directory enumeration. Without `read:compliance_user_data`, List organization users returns 403 Forbidden.